**`ClaudeSDKClient` in the Claude Agent SDK for Python**

`ClaudeSDKClient` is the client in the Claude Agent SDK for Python that keeps conversation state across several queries. It is opened as an async context manager and configured with a `ClaudeAgentOptions` object:

```python
from claude_agent_sdk import ClaudeAgentOptions, ClaudeSDKClient

async with ClaudeSDKClient(
    options=ClaudeAgentOptions(model="claude-opus-5-5")
) as research_agent:
    ...
```

Inside the block, every `receive_response()` call builds on the context that came before it. The SDK's standalone `query()` function works differently: it creates independent, stateless sessions, so a later call has no memory of an earlier one.